**`type`, `media_type`, `data`: the base64 trio**

A `base64` source in the Claude Messages API consists of three fields, each with its own job. `type` is set to `"base64"` to announce inline delivery. `media_type` names the format, such as `image/jpeg` for a .jpg file. `data` holds the image as a base64-encoded string. In Python, where `image_data` is that string, the object looks like this inside its image block:

```python
{
    "type": "image",
    "source": {
        "type": "base64",
        "media_type": "image/jpeg",
        "data": image_data,
    },
}
```